**The redocly skill (Redocly plugin for Claude)**

The skill named `redocly` shares its name with the plugin that contains it, the Redocly plugin in the Claude marketplace. It sets up, writes, previews and publishes documentation with Redocly, and it also works on existing Redocly projects. Its description says to use it when, for example, a user wants to set up Redocly in a repository, create a docs site or document an API.